**Avoiding empty matches when parsing a Claude Agent SDK plan**

A regular expression that looks for `<plan>` tags in agent output can match an empty or nearly empty pair. The Claude Cookbook's Python chief of staff agent guards against this when capturing plan mode output by rejecting anything that is not longer than a minimum, 200 characters by default:

```python
match = re.search(r"<plan>(.*?)</plan>", text, re.DOTALL)
if match:
    extracted = match.group(1).strip()
    if len(extracted) > min_length:
        return extracted
```

The threshold is the `min_length` argument of the helper function `extract_plan_from_xml`.